**Writing a setup checklist so teammates can use `ant` with Claude on Amazon Bedrock. What belongs on it?**

Three items, all for the latest version of the `ant` CLI.

1. Choose the region with `ANTHROPIC_BEDROCK_REGION` or the `--bedrock-region` flag. Either one sends requests to the `bedrock-runtime` endpoint.
2. Leave unset everything that takes precedence over the region and can route the request elsewhere: `ANTHROPIC_API_KEY`, `ANTHROPIC_AUTH_TOKEN`, an `ant` profile set with `--profile` or `ANTHROPIC_PROFILE`, Workload Identity Federation variables, and settings for other cloud platforms.
3. Verify using the same region setting, and look for `(active)` on the `Bedrock` row:

```bash
ANTHROPIC_BEDROCK_REGION=us-west-2 ant auth status
```